**Decision guide: which Model Context Protocol group owns my question?**

Many questions near MCP authorization look like work for the MCP Authorization Interest Group (Auth IG) but belong elsewhere or are shared. Match your question to a case below.

**You want to know how your host application should log in its own users.** End-user authentication to an MCP client is decided by the host. It is not a protocol matter, and the Auth IG leaves it out of scope.

**The question is about TLS, mTLS, or certificate handling.** Take it to the Transports WG, the working group that owns transport security.

**You need to establish who a server is, its provenance, or whether to trust it.** Server identity, provenance, and trust signalling are handled by the Server Card / Registry efforts.

**Your server runs over stdio or WebSocket and needs credentials.** This one is for the Auth IG. MCP specifies authorization at the HTTP transport level today, so the group covers credential patterns for stdio, WebSocket, and future transports that the HTTP spec does not directly reach. The Transports WG is related, since a change to a transport can move where credentials travel.

**You have found an authorization attack surface.** The Auth IG catalogues token confusion, confused-deputy problems, audience mismatch, and redirect handling as input to MCP's Security Best Practices documentation. If the issue is token-audience confusion, issuer validation, or account-linking risk, it sits on the line between the Auth IG and the Security IG.

**An MCP client acts through a chain of agents or tools.** On-behalf-of token exchange, access to downstream resources, audience restriction, and consent in such chains are in scope for the Auth IG, with heavy overlap with the Agents IG's agentic use cases.